Someone who belongs to several organizations, or who also has an individual Claude plan, loses their sessions in all of those places when one Claude Enterprise organization signs them out. The reason is ownership: sign-in sessions, push-notification registrations, and devices trusted for sensitive actions are attached to the account. OAuth tokens are the one exception, since just those issued for the calling organization are ended. This is how the beta Admin API request `POST /v1/organizations/users/{user_id}/sign_out` is scoped.